**Q: My understanding is that Jam's MCP only hands the video of a recording to Claude, and that it works nowhere else. Correct?**

No, on both counts. Jam's listing in the Claude Marketplace names four places where a Jam link can be dropped: VS Code, Cursor, Windsurf or Claude. It also says that the whole recording arrives pre-packaged, which means video, console, network and logs, and the video is only one of those four parts.

The listing calls Jam's MCP "the fast lane between Jam recordings and your dev tools." Jam itself records the screen and collects automatic context for issues, and the step that the user takes is to drop the link to a recording into one of those four tools.